Two kinds of block in a Claude API response stand for reasoning with nothing to read, and they aren't equivalent. One is a `thinking` block left empty by `display: "omitted"`. The other holds only encrypted data because part of the reasoning was redacted for safety, and its type is `redacted_thinking`. Since the type name differs, selecting blocks by type `thinking` alone loses it, no warning appears, and the turn is broken. It has to be returned like other thinking blocks.